**What to tell Claude when clustering entity names**

A request to merge duplicate entities should account for every name, keep distinct things apart and pick a good label. The Claude Cookbook knowledge graph guide instructs `claude-sonnet-5-5` to place each name in exactly one cluster's aliases list, to give a distinct entity its own single-element cluster, to consult descriptions so that a shared name alone causes no merge, and to choose the most complete, unambiguous form as canonical. In Python, `entities` (extracted entity dicts) become "- name: description" lines that fill the `<entities>` tags of the template named `RESOLVE_PROMPT`.

```python
unique = {}
for e in entities:
    unique.setdefault(e["name"], e["description"])
entity_list = "\n".join(f"- {name}: {desc}" for name, desc in unique.items())
```